The pilot of a tutoring tool at a language school has ended. Mateo, the school's IT contractor, is tidying up and wants to detach the pilot's workspace from the service account that was used during the trial.

Remove Workspace From Service Account, a Claude API endpoint listed in the beta API reference, handles this. Its path takes two identifiers, where the add and list endpoints take only one:

```
DELETE /v1/organizations/service_accounts/{service_account_id}/workspaces/{workspace_id}
```

Mateo fills in `{service_account_id}` with the service account's ID and `{workspace_id}` with the ID of the workspace he is removing. The request must carry an OAuth access token with the `org:admin` scope, which comes from `ant auth login --scope org:admin` or from a workload identity federation rule. Admin API keys are not accepted for this call, so a cleanup script that authenticates with one needs the OAuth token instead.